**Works on my laptop, fails on theirs**

A vendor ships a load-testing tool that customers call from Claude Code. On the developer's machine, long tests start normally. Several customers see the same call fail with an `Unsupported result type` error.

The tool is a Model Context Protocol (MCP) server that answers long calls with a task, and its task answer skips the timestamps and sets `pollIntervalMs` to `null`. Claude Code v2.1.317 and later accepts a task answer that omits `createdAt`, `lastUpdatedAt` or `ttlMs`, or that sets `pollIntervalMs` to `null`. Before v2.1.317, such calls failed with that error, which explains the failures for customers on older versions.

To work with both, the server should send all three fields, which the MCP tasks extension requires anyway (`ttlMs` may be `null`). It should send `pollIntervalMs`, the milliseconds between status checks, as a number or leave it out entirely.